**Q: I'm trying Claude Cowork for the first time. How does it get at my files, and where does the finished work end up?**

You decide which folders Claude Cowork can use. The file access feature lets you select the folders it may read from and write to, and completed work is delivered straight back into those same folders. If you point it at a folder of sales notes and ask for a summary report, look in that folder for the report when the task is done.

Working with local files requires the Claude Desktop app, which runs on macOS, Windows, and Linux (Linux is in beta). Claude Cowork comes with paid Claude plans, and it needs an active internet connection throughout the session.